A yoga studio chain keeps its class rosters behind a tool server that demands a token. The developer drafts the assistant's definition and looks for a field beside the server address where the token could be pasted.

Claude Managed Agents keeps the two apart. Authentication for an MCP server, a remote server that supplies tools to an agent, does not go in the agent definition. In the body of `POST /v1/agents`, this server entry holds just `type`, `name` and `url`:

```json
"mcp_servers": [
  { "type": "url", "name": "my-tools", "url": "https://my-mcp-server.example.com/sse" }
]
```

Credentials live in a vault, a separate resource that is attached when a session (one run of the agent) is created. The body of `POST /v1/sessions` names it:

```json
{
  "agent": "agent_abc123",
  "environment_id": "env_abc123",
  "async_tools": { "type": "enabled" },
  "vault_ids": ["vlt_abc123"]
}
```

Both requests send the beta header `anthropic-beta: managed-agents-2026-04-01`. The studio's token belongs in the vault that `vault_ids` points to.